**Q: If MCP moves from dated spec versions to semver, does the deprecation policy have to be rewritten?**

It would apply unchanged. Two Model Context Protocol proposals are involved, and they answer different questions. SEP-1400 proposes swapping date-based revision identifiers, such as `2025-06-18`, for semantic versioning, so it concerns how revisions are numbered. SEP-2596 (created 2026-04-17) concerns how features inside a revision are retired. Its removal window is measured from the release of a revision, not from the revision's identifier, so the naming scheme has no effect on it. Whether revisions carry dates or semantic version numbers, the twelve-month minimum is counted the same way.